Setting up tags in a new help desk, an administrator named Kwame wants them to match the labels that Claude will be applying when it sorts tickets. He needs the full list and wants to know how a ticket ends up under one label or another.

The ticket-triage skill, found in the customer-support plugin in Anthropic's repository anthropics/knowledge-work-plugins, uses a taxonomy of nine categories: Bug, How-to, Feature request, Billing, Account, Integration, Security, Data and Performance.

Every category comes with a description and a set of signal words, meaning terms in a customer's message that point toward that category. Billing, for instance, is described as "Payment, subscription, invoice, or pricing issues" and has signal words such as charge and refund, while Performance lists slow and timeout. A ticket receives one of the nine as its primary category and may receive another as a secondary one, so Kwame needs nine tags.